To stop being prompted to run a security scan after a push, set `CLAUDE_SECURITY_SCAN_TIP=off`. The prompt comes from the Claude Security plugin for Claude Code, which also counts how often it makes this suggestion as part of its telemetry. Keeping usage counts from being sent to Anthropic is handled by Claude Code's own settings, whereas the switch for the suggestion is `CLAUDE_SECURITY_SCAN_TIP`.